**How do I stop a Managed Agents environment from reaching arbitrary hosts?**

Set the environment's `networking.type` to `limited` and allow only the hosts the agent needs. That is the recommended secure network setting in Claude Managed Agents (beta). The permitted hosts go in `allowed_hosts` (`allowedHosts` in the Java and PHP SDKs, `AllowedHosts` in C# and Go).

Specify `networking` in every environment create request, because a request that omits it might get `unrestricted`. This setting applies to cloud environments; for a self-hosted sandbox, you put equivalent limits in your own firewall. Files, memory stores, and GitHub repositories that you attach remain available to the agent whatever the host list contains.